The VS Code extension of Claude Code received two changes in version 2.1.120. First, the `/usage` command was changed to open the native Account & Usage dialog, where it had been returning the session cost as plain text. Second, voice dictation began respecting the `language` setting stored in `~/.claude/settings.json`. Both changes are specific to VS Code.